At a small fitness studio, Marcus maintains the members' React Native app. He wants one button that joins a live class on Zoom and another that lets an instructor start one, and he needs to know how the component gets at those actions and when it is safe to call them.

The Provider Hook Pattern example in the partner-built Zoom plugin for Claude (GitHub repository anthropics/knowledge-work-plugins) covers `@zoom/meetingsdk-react-native`. A component obtains the wrapper by calling the `useZoom` hook:

```tsx
import { ZoomSDKProvider, useZoom } from '@zoom/meetingsdk-react-native';

function MeetingActions() {
  const zoom = useZoom();
  // zoom.joinMeeting / zoom.startMeeting / zoom.cleanup
}
```

His join button would use `zoom.joinMeeting`, the instructor's button `zoom.startMeeting`, and `zoom.cleanup` is on the same object. The example attaches one warning: "Do not call wrapper methods before provider initialization is complete." Marcus therefore holds off on all three calls until `ZoomSDKProvider` has finished initializing.